The response of List Invites (`GET /v1/organizations/invites`, in the Claude API's beta organization API) has four top-level fields. `data` is an array of `BetaOrganizationInvite` objects. `first_id` and `last_id` are each a string or null and give the first and last IDs in `data`. `has_more` is a boolean that indicates whether more results exist in the requested page direction.